Call tags, the dialing queue and the call flow each have named tools in one Claude marketplace plugin. The tool for call tags is `allo_add_call_tags`, the dialing queue has both `allo_add_to_dialing_queue` and `allo_get_dialing_queue`, and the call flow has `allo_get_call_flow`. The plugin that provides them is Allo, which also pulls call transcripts and recordings directly from Claude.